A data engineer has packaged his team's conventions for Claude and has also set up separate helper agents for coding and for writing docs. He asks whether the helpers can draw on those packaged conventions or whether only the main agent can.

Anthropic's "Skills explained" guide answers yes. In Claude Code and the Agent SDK, subagents can access and use Skills just like the main agent. Subagents are self-contained agents with their own context and tool permissions, and Skills are folders of instructions, scripts and resources loaded when relevant.

The guide illustrates this with two pairings. A python-developer subagent can use the pandas-analysis Skill to perform data transformations that follow team conventions. Meanwhile, a documentation-writer subagent uses the technical-writing skill to format API documentation consistently. The engineer can keep his conventions in Skills and let the specialized subagents apply that portable expertise.